Before passing a turn from Claude Fable 5.1 to Claude Opus 5, a film-location scouting assistant makes a backup of the chat, filters out the reasoning by hand, and wraps the call in a retry for the expected rejection.

The Claude API makes those steps unnecessary for the switch itself. Claude Opus 5 and Claude Fable 5 cannot read Claude Fable 5.1's `thinking` blocks, so the API leaves them out of that one call. Three things follow:

- The dropped tokens are not billed.
- The client's `messages` array is never edited, and the blocks stay in the history.
- As of 2026-09-03 the request is not a 400, whether `prefix_mismatch_behavior` is `"error"` or `"drop_block"`.

The assistant can send the full history unchanged. The cost is that the older model answers that turn without Claude Fable 5.1's reasoning. With the preserved-thinking beta header on, each omitted block is reported as `model_binding_mismatch`.